**Q: New here. Is there a way to write the first few words of Claude's answer myself, so it skips the intro?**

A: The Messages API calls that a prefill: text you write in an `assistant` message placed last in `messages`. It sets how the response starts, such as a fixed format or no preamble. Position is what defines it. You may write `assistant` messages elsewhere in the list, but those aren't prefills. Only Claude 4.5 and earlier models accept one, unless retired on your platform. Other models return a 400 error.

```python
messages=[
    {"role": "user", "content": "Name a primary color."},
    {"role": "assistant", "content": "Color:"},
]
```

A model such as Claude Opus 4.5 (deprecated on Anthropic-operated platforms) continues from `Color:`, and the response holds only the continuation. Join the prefill and the `text` value in your code for the full text.